Dolores has sold houses for twenty years and keeps her transactions in TurboOffice. She already uses Claude to think through her day, and she wonders whether she can handle her sales there as well, without switching between two tools to see which paperwork a closing still lacks.

The Turbooffice plugin in the Claude marketplace is meant for this. It lets users work their real estate deals in TurboOffice from Claude, and it covers offers, contracts, documents, tasks and what each deal still needs. The plugin includes a connector, also named Turbooffice, which connects to turbooffice.ai. Dolores can install the plugin with the "Add to Claude" button on its marketplace listing and then ask about her deals from Claude.